Someone who needs to catch up on what a team decided can search the team's discussions from Claude and follow links to the threads where the decisions were made. Someone preparing a campaign analysis or a weekly business review can pull together data from connected tools. Both capabilities are described in the Claude marketplace listing for the Type plugin.